**Decision guide: keep, archive or delete in Claude Managed Agents**

A Claude Managed Agents run has ended, and you have three options for its session. Two of them cannot be undone.

| Option | Call | Effect | Reversible? |
| --- | --- | --- | --- |
| Keep | none | Session stays as a debugging record in the Console session viewer | Nothing to reverse |
| Archive | `client.beta.sessions.archive(sessionId)` | Session becomes read-only | No, there is no unarchive |
| Delete | `client.beta.sessions.delete(sessionId)` | Session is removed | No, deletion is permanent |

**Default to keeping the session.** Questions about a run often come afterwards, and the Console session viewer is where its user goes to debug it. Suppose the agent seemed to lose detail late in a long conversation. The session's events can show whether `agent.thread_context_compacted` was emitted, which happens when the history is summarized to fit the context, and that event's `pre_compaction_tokens` value indicates how much was squeezed. A deleted session offers no such record.

**Archive only on an explicit request.** Choose it when the session's user asks for it and accepts that the session will be read-only from then on. In TypeScript, the calls on the beta sessions resource are:

```typescript
await client.beta.sessions.archive(sessionId);
```

**Delete only on an explicit request as well.**

```typescript
await client.beta.sessions.delete(sessionId);
```

Neither call belongs in routine cleanup code that runs after every job.

**Take extra care with agents and environments.** These are separate resources that sessions reference, and archiving either one is also permanent. The consequence reaches forward in time: once an agent or an environment has been archived, no new session can reference it. Before archiving one, confirm that nothing will need to start another session with it.